**Am I right that the theme in a piece made with the algorithmic-art skill is meant to stay hidden instead of being spelled out for viewers?**

Yes. Anthropic's algorithmic-art skill, part of the anthropics/skills repository, has Claude draw a conceptual reference from the user's request and embed it in the algorithm. It says the reference must be so refined that it enhances the work's depth "without announcing itself."

The skill expects two kinds of viewers. Someone familiar with the subject should feel the reference intuitively, while others simply experience a masterful generative composition. It compares the effect to a jazz musician quoting another song: only those who know will catch it, but everyone appreciates the generative beauty. The skill labels this guidance very important.